The limits and expiry that apply to files sent from a Claude chat through WeTransfer are those of the sender's WeTransfer plan, and the record of the send is found in the sender's transfer history. The reason is that the WeTransfer plugin for Claude makes all of its transfers inside that person's own account.